**Q: I'm writing the retry logic for an MCP client and want one code path. Could I always send `requestState`, with an empty string when the server gave me none?**

No, the retry has to mirror what the server sent. In the MCP 2026-07-28 specification, `requestState` is an optional opaque string in an `InputRequiredResult`, the response a server returns when it needs additional input. Two rules apply:

- If the result contains `requestState`, the client MUST echo back the exact value of that field when retrying the original request.
- If the result does not contain `requestState`, the client MUST NOT include one in the retry.

An empty placeholder breaks the second rule, so omit the field entirely. When a value is present, pass it along unchanged, because clients MUST NOT inspect, parse or modify it.